**Q: Node.js, Zoom OAuth. How do I generate `state`, and where do I keep it?**

Generate it with the `crypto` module and keep it server-side in the session. `state` is the OAuth parameter that protects against Cross-Site Request Forgery (CSRF). The partner-built Zoom plugin for Claude, in anthropics/knowledge-work-plugins, does both jobs inside the `/auth` route of its example:

```javascript
const crypto = require('crypto');

app.get('/auth', (req, res) => {
  // Generate cryptographically secure random state
  const state = crypto.randomBytes(16).toString('hex');

  // Store in session (server-side)
  req.session.oauthState = state;
  // ...
});
```

The call `crypto.randomBytes(16).toString('hex')` supplies a cryptographically secure random value. Saving it as `req.session.oauthState` lets the callback route compare it later with the state that Zoom sends back.